The `./scripts` directory of the Anthropic C# SDK (anthropics/anthropic-sdk-csharp) holds the entry points for development: `bootstrap`, `build`, `test`, `format` and `lint`, with more detail in CONTRIBUTING.md. The `build` script compiles two solutions, `Anthropic.sln` and `examples/Anthropic.Examples.sln`. CLAUDE.md asks contributors to run `format` and `lint` before pushing any change to C# or project files:

```bash
./scripts/format
./scripts/lint
```